An error message that says why an operation failed and points to an alternative gives an agent something to act on. That improvement was requested for the example `calculator` tool in the Claude Cookbook's "Tool evaluation" recipe (September 2025, model set to `claude-sonnet-4-6`). The pH task's agent noted that the errors named missing functions without offering alternatives or guidance on supported syntax. The mortgage task's agent listed explanatory, alternative-suggesting errors among its areas for improvement in the sample report's Feedback.